While debugging a tool built on the Claude Agent SDK for Python, a freelance programmer suspects the fault lies either in how the command-line process is managed or in how messages are parsed. He needs to know which files to step through.

The CLAUDE.md file in the anthropics/claude-agent-sdk-python repository places both concerns in `src/claude_agent_sdk/_internal/`, the directory it describes as holding internal implementation details. Two files there match his two suspicions. `transport/subprocess_cli.py` handles CLI subprocess management; the README notes that the Claude Code CLI is bundled with the package and used by default. `message_parser.py` holds the message parsing logic.

The full paths he opens are:

```
src/claude_agent_sdk/_internal/transport/subprocess_cli.py
src/claude_agent_sdk/_internal/message_parser.py
```

He starts with the first for a process problem and with the second for a parsing problem.